# Exercise with Solution: Reporting Unanswered Requests in a Message Batch (Claude API, Rust)

**Task.** A shop generates product blurbs with `claude-opus-5-6` through a Message Batch, a group of requests submitted together. Using the Anthropic Rust SDK, (a) build the entry for the product `lamp-07`, and (b) write a report that names each product whose request errored, was canceled or expired.

**Solution (a).** One builder produces the request parameters, and a second combines them with a `custom_id`, the caller's own label for the request. The product code serves as that label.

```rust
let id = "lamp-07";
let prompt = "Write a blurb for a brass desk lamp";
let params = BatchCreateRequestParams::builder()
    .model("claude-opus-5-6")
    .messages([MessageParam::user(prompt)])
    .max_tokens(16000)
    .build();
let entry = BatchCreateRequest::builder().custom_id(id).params(params).build();
```

**Solution (b).** For each `line` read from the ended batch's results:

```rust
let id = line.custom_id;
match line.result {
    MessageBatchResult::Succeeded(_) => {} // examined elsewhere, including its stop_reason
    MessageBatchResult::Errored(result) => {
        eprintln!("[{id}] {:?}", anthropic::ErrorEvent::from(&result.error).kind());
    }
    other => eprintln!("[{id}] {}", other.kind()),
}
```

**Discussion.** The report takes the product code from `line.custom_id`, which returns the label set in part (a). Counting lines would risk naming the wrong product, since results can come back in any order.

Succeeded, errored, canceled and expired are the four endings of a request. Two have their own arms above, and the `other` arm prints the kind for canceled or expired ones. An errored request needs a conversion step: `anthropic::ErrorEvent::from(&result.error)` yields a value whose `.kind()` indicates what went wrong.